**lbo-model: clarifying requirements first**

Anthropic's lbo-model skill, found in the model-builder agent plugin of the anthropics/financial-services GitHub repository, tells Claude to settle requirements before it fills any formula in a leveraged buyout (LBO) template. Claude is to examine the template's structure, identifying all sections, the timeline and any existing formulas. It is to ask the user when the structure, the calculation methods or the requirements are ambiguous, and to confirm key assumptions such as inputs and calculation preferences. Formula work begins only after the template is understood.